A workforce planner at a hotel group moves support staff between call lines every week, sometimes one person and sometimes a whole group, and asks a developer to sync those moves from the scheduling system.

The developer works with Zoom Contact Center queue agents and queue teams. The Zoom plugin for Claude, in `anthropics/knowledge-work-plugins`, includes a granular scopes reference that lists the OAuth scope (the permission string an app requests) for each endpoint:

| Task | Scope |
|---|---|
| List queue agents | `contact_center:read:list_queue_agents:admin` |
| Assign queue agents | `contact_center:write:queue_agent:admin` |
| Update a queue agent | `contact_center:update:queue_agent:admin` |
| Unassign a queue agent | `contact_center:delete:queue_agent:admin` |
| Assign queue teams | `contact_center:write:queue_team:admin` |
| Unassign one team or multiple teams | `contact_center:delete:queue_team:admin` |

Individual moves use the `queue_agent` scopes, and group moves use the `queue_team` pair, where one delete scope serves both single and multiple unassignment.